The top 3-5 issues in a contract, each with a severity flag, go under the heading Key Findings when Claude follows the contract review template in Anthropic's Legal Productivity Plugin. Advice on how to approach the negotiation, what to prioritize and which points are candidates for concession belongs under Negotiation Strategy. Specific actions for the user to take are placed last, under Next Steps. All three headings come from the output format of the plugin's `/review-contract` skill.